An embedded-systems engineer wants to reproduce a failing Claude Desktop connection by hand. She types `ssh devbox` from memory, forgetting that she gave Desktop a custom port and a particular key, so her test doesn't match what the app does.

When the error's **View details** shows no `ssh` command to copy, build the test from the SSH connection's settings in Claude Desktop. Run `ssh -v`, then `-i` with the **SSH key (optional)** value, `-p` with the **SSH port** value, and finally the **SSH host** value:

```bash
ssh -v -i ~/.ssh/id_ed25519 -p 2222 devbox
```

Here the key field holds `~/.ssh/id_ed25519`, the port is `2222` and the host is `devbox`. If the key field is empty, leave out `-i`; if the port field is empty, leave out `-p`. On Windows, she runs the command in PowerShell, since Desktop doesn't use the `ssh` in Git Bash or WSL.